**Create new agent** is the option to select in the **Agent** dropdown menu of the Claude Console's Create session dialog box when a Claude Managed Agents session needs a tunneled MCP server. The dialog box can add MCP servers only to a new agent, so this choice is required. After selecting it, type a name for the agent in the **Name** field. A tunneled server is one reached through an MCP tunnel, which is in research preview on Claude Platform.